Self-service analytics is now done by everyone at Cyera, according to Steve Klementowski, the company's VP of AI, speaking about Cyera's use of Claude. He described a pent-up need among employees to do their own data analysis. Klementowski said the change has helped scale Cyera's analytics team, which focuses less on doing the analytics and more on how to provide people with the data and the context around it.